**Q: The tool names in my UI look ugly because I'm printing whatever raw name comes over the wire. Do I have to maintain my own label map for the TypeScript Agent SDK?**

Check `tool_use_meta` first. Version 0.3.179 of the Claude Agent SDK for TypeScript added an optional `tool_use_meta` sidecar, an extra field carried on assistant messages. It holds display-friendly names for tool calls, so SDK consumers can render human-readable labels instead of raw wire names.

Version 0.3.181 added `tool_use_meta.icon_url`, which is populated from MCP server directory metadata and gives your UI an icon URL to use beside the label. Since the sidecar is optional, write your rendering code to handle an assistant message that doesn't include `tool_use_meta`.